**Phrases to avoid in a gateway's spend limit message**

The spend limit message that an LLM gateway sends to Claude Desktop in `error.message` should stay clear of phrases that the app looks for in errors. Examples are "usage limit", "hit your limit", "hit your monthly limit", "out of usage", "budget exceeded", and "credit balance is too low". When the message contains one of them, Claude Desktop can show its own card or text in place of the gateway's wording.